**I see `anthropic-dlp/1` in our proxy's access logs. Is that Inference hooks traffic, and what else comes with it?**

That string is the `User-Agent` on every Inference hooks request that Anthropic sends to your AI security server, the HTTPS service that a Claude Enterprise organization runs to allow or deny requests. Three headers are fixed:

```
Content-Type: application/json
User-Agent: anthropic-dlp/1
Accept-Encoding: identity
```

Any custom request headers that your administrator configured are sent alongside them, and the `webhook-*` signature headers join once the organization has a signing secret. To confirm that a request is authentic, use signature verification.